**Anthropic CDN hosts for Claude Desktop**

Anthropic's CDN hosts serve both the application code and the user content that the Claude Desktop app loads. An enterprise firewall in front of machines running Claude Desktop, including its Code tab (Claude Code in the desktop app), has to let these through:

```text
anthropic.com
*.anthropic.com
claude.ai
*.claude.ai
claude.com
*.claude.com
claude.app
*.claude.app
*.claudeusercontent.com
*.claudemcpcontent.com
```

This list covers Anthropic hosts only. Browser checks also require the third-party hosts `hcaptcha.com`, `*.hcaptcha.com` and `challenges.cloudflare.com`.